**`advisor_redacted_result` still reports truncation**

`advisor_redacted_result` is the encrypted result variant of the beta advisor tool (`advisor_20260301`, Claude Messages API). Its advice arrives in `encrypted_content`, yet it carries `stop_reason` when the advisor hits the `max_tokens` set on the tool definition, whichever advisor model is used:

```json
{
  "type": "advisor_tool_result",
  "tool_use_id": "srvtoolu_abc123",
  "content": {
    "type": "advisor_redacted_result",
    "encrypted_content": "EqQBCkYIBRgCIiQ3YTAwMjY1Mi1mZjM5LTQ1NGUtODgxNC1kNjNjNTk1ZWI3Y...",
    "stop_reason": "max_tokens"
  }
}
```

Use that field to choose between raising the cap and letting the executor model proceed with partial guidance. `output_tokens` on the matching `advisor_message` entry in `usage.iterations` shows how close each call came to its cap.